Oskar supervises dispatch at a courier firm. His morning overview of deliveries used to fetch everything afresh whenever he opened it. Last week someone also altered a chart, and he couldn't tell who did it or how to get the old one back.

Claude Data, the generally available version of Claude Dashboards since November 10, 2026, handles both complaints. Previously, every dashboard would reload on every load. Dashboards now support caching for faster loading, and refresh cadences, meaning how often the data is refreshed, can be set on a per-dashboard basis. Oskar can give the deliveries dashboard one cadence and a monthly summary another.

For the altered chart, Claude Data has tracked changes. They show who has made edits and allow a rollback to a specific version if needed, so Oskar can see the editor and restore the earlier version.